A professor is curious about having an AI assistant modeled on her for her course. Before uploading her materials, she asks what happens to them and to her students' names.

Anthropic's case study on Praxis AI describes how Praxis handles both. Praxis creates digital twins of professors using Claude in Amazon Bedrock. According to the case study, Amazon Bedrock lets Praxis protect user privacy and institutional intellectual property (IP) in secure instance "vaults." The listed controls are secure API authentication, SSO (single sign-on) authorization and protected data processing. CEO David James Clarke IV said, "All our student identity information is anonymized, and all institutional IP, including the content we use for retrieval-augmented generation, is protected." Retrieval-augmented generation means the model draws on retrieved content when it answers.